Every few days a ticket reaches Hana's help desk: Claude Code worked on a researcher's Mac yesterday and is blocked today. Her workaround has been to paste the file's new fingerprint or folder location into the endpoint security console each time.

The pattern comes from the kind of rule she wrote. A macOS allowlist rule that matches a file hash or an exact path can break when Claude Code updates. Each release has a new hash. The native installer, Homebrew, and the VS Code extension also place each version's binary at a new path, so a path rule goes stale too.

Hana can replace those rules with one based on the code signature, using Team ID `Q6L2SF6YDW` and signing identifier `com.anthropic.claude-code`. A rule on those two values keeps matching after Claude Code is updated. Other Anthropic apps, including Claude Desktop, share that Team ID.